**Why did Spellbook switch its contract review from Sonnet 4.6 to Opus 4.6?**

Consistency. Customers of Spellbook, the legal AI company, told the team, in effect, "I feel like I have to run it three or four times to find everything." After that feedback, Spellbook moved its review surface from Claude Sonnet 4.6 to Claude Opus 4.6. The company tests for this directly: one evaluation runs the same contract review, with the same prompt and the same contract, ten times in a row and scores how consistently issues get flagged. The reasoning is that a lawyer only trusts a review they don't have to repeat.